**Q: Since moving a no-thinking workload from Opus 5 to Fable 5.2, my `content[0].text` line no longer gets the answer. Why, and is there anything else I should revisit?**

Claude Fable 5.2 always runs adaptive thinking, and `thinking` blocks come first in the Messages API response. Code written for Claude Opus 5 with thinking disabled may assume that the reply is at position zero, which is no longer a safe assumption. Choose content blocks by their `type`, picking out the `text` blocks, and stop indexing by position.

Look at `max_tokens` too. That limit covers thinking and response text together, so a value chosen when Claude Opus 5 ran without thinking needs a fresh look on `claude-fable-5-2`.